**`weather-server-typescript`**

`weather-server-typescript` is a sample Model Context Protocol (MCP) server written in TypeScript and kept in the `modelcontextprotocol/quickstart-resources` repository. It gives developers who have no TypeScript MCP server of their own something to publish while learning the MCP Registry (currently in preview). These commands clone the repository, copy out the sample, delete the clone and enter the sample's directory:

```bash
git clone --depth 1 https://github.com/modelcontextprotocol/quickstart-resources.git
cp -r quickstart-resources/weather-server-typescript .
rm -rf quickstart-resources
cd weather-server-typescript
```